Short-lived GitHub tokens are the habit at a concert-lighting software shop, and an agent rewriting its cue editor regularly outlasts them. The current workaround stops the session and starts another with a fresh token.

A running Claude Managed Agents session can accept a new token for a repository it already has mounted as a `github_repository` resource. The update call takes the resource's ID, the session ID and the replacement token. In the TypeScript SDK:

```ts
await client.beta.sessions.resources.update(resourceId, {
  session_id: session.id,
  authorization_token: process.env.NEW_GITHUB_TOKEN,
});
```

The resource `id` is returned when the session is created, and `resources.list()` returns it too if it was not saved. Rotation covers the credential only. The set of mounted repositories is fixed for the lifetime of the session, so swapping one repository for another still means creating a new session.